`client.beta.sessions.retrieve` is the Python SDK call for polling an outcome's status in Claude Managed Agents (beta), matching `GET /v1/sessions/{session_id}`. An outcome is a target result that a grader evaluates against a rubric. The session that comes back has an `outcome_evaluations` array, and each entry carries a `result`. Polling this way is an alternative to listening for `span.outcome_evaluation_end` on the event stream.

```python
session = client.beta.sessions.retrieve(session.id)
for outcome in session.outcome_evaluations:
    print(outcome.outcome_id, outcome.result)
```